**Q: MCP SEP statuses `final`, `superseded`, `withdrawn`: meaning, and who sets each?**

A: These three statuses of a Model Context Protocol Specification Enhancement Proposal (SEP) work as follows:

- `final` describes a SEP whose artifacts are all complete and whose PR is merged. The sponsor sets it.
- `superseded` marks a SEP that a newer SEP has replaced. The sponsor sets this one as well, and the newer SEP carries a `Supersedes:` line in its header.
- `withdrawn` means the author withdrew the proposal. Either the author or the sponsor can set it.

The sponsor is the Maintainer or Core Maintainer named in the SEP's `Sponsor` header, acting for the sponsoring working group or for the Core Maintainers.